The public OnChainDiligence MCP connector, listed in the Claude marketplace, exposes three tools, and all three are read-only. `inspect_payment` inspects a payment proposal. `get_receipt` retrieves a public signed OCD receipt, where OCD stands for OnChainDiligence. `verify_receipt` verifies a receipt proof. OnChainDiligence itself is evidence and reconciliation infrastructure for autonomous-agent payments and does not execute payments.